Claude for Small Business, Anthropic's package of connectors and ready-to-run workflows, is available on every paid Claude plan. For businesses with more than one person, Anthropic recommends the Team plan. Getting started takes three steps: install it, say "set me up," and connect a tool or two. Claude Academy hosts a step-by-step install guide and a list of the workflows.